**Input tokens are most of what our Claude agent fleet costs. What architectural change actually converts cache writes into reads?**

Two designs do it when input cost dominates. The first is to run fewer parallel lanes and give them a byte-identical shared prefix. Claude's prompt cache matches on exact bytes, so place the common context first, set the `cache_control` breakpoint at its end, and put each lane's own instructions after it. Let one request begin streaming before the others start, because an entry can't be read until then.

The second is to have one worker make N sequential passes over the context, so later passes read the entry that the first one wrote. Either design replaces the pattern where N workers with slightly different prompts each pay for a separate write.